After a routine upgrade, Deepak, who runs operations for a PHP logistics platform, notices new entries for Claude requests in his tracing dashboard. Nobody on his team wrote code to record them.

They come from the Anthropic PHP SDK itself. Version 0.58.0, released on 2026-10-14, added native support for OpenTelemetry tracing. When an app registers a global tracer provider, the SDK creates spans with that provider after the upgrade, and those spans are exported along with the rest of the app's traces. Requests also get trace context headers from the global propagator.

Deepak can leave this on and see Claude calls beside his other traces. If he prefers to disable it, he has two options: pass `openTelemetry: false` to the client, or set an environment variable.

```bash
export ANTHROPIC_OPEN_TELEMETRY=false
```